**Sandbox-per-session and shared memory stores**

Sandbox-per-session is the pattern in self-hosted Claude Managed Agents where each session runs in its own fresh container. It resolves a limit on memory stores automatically. Two sessions cannot mount the same store on one host at the same time, because both need the same path under `/mnt/memory/`. When every session has a sandbox of its own, the conflict does not arise.